**Getting old Claude projects back for a re-added member**

Previous projects and their associated chats cannot be put back into the account of a user who was removed from a Claude Team or Enterprise organization and then re-added with the same email. Neither a restore nor a transfer is available. What the organization can do is obtain the member's project data and chats, with the caveat that custom data retention settings may have an impact. That is done through an export by the Primary Owner.